**The core MCP Apps pattern**

MCP Apps are assembled from two primitives, or basic building blocks, of the Model Context Protocol (MCP). The first is a tool that declares a UI resource in its description. The second is the UI resource itself, which renders data as an interactive HTML interface. Combining the two is the core pattern: the tool points to the interface, and the resource supplies what the host application shows in the conversation.